**Q: Before I show an attachment button in my Zoom Video SDK web chat, can I check that files are allowed and how big they can be?**

Both checks are available on the chat client. `isFileTransferEnabled()` tells you whether chat file transfer is on. `getFileTransferSetting()` returns the file transfer settings, which include `maxFileSize`, the largest allowed file. The chat guide in the partner-built Zoom plugin for Claude reads the settings only once it knows transfer is enabled:

```javascript
const isEnabled = chatClient.isFileTransferEnabled();

if (isEnabled) {
  const settings = chatClient.getFileTransferSetting();
  console.log('Max file size:', settings.maxFileSize);
}
```

The guide's example `ChatManager` class compares `file.size` with `maxFileSize` before sending and reports the limit in bytes.